**Q: Writing a config allowlist. Exact Claude model IDs that accept fast mode, plus any caveats?**

Five IDs support fast mode, the option that raises output tokens per second by up to 2.5x at premium pricing:

| Model ID | Status |
| --- | --- |
| `claude-fable-5-2` | Available |
| `claude-mythos-5-2` | Available |
| `claude-opus-5-5` | Available |
| `claude-opus-5-6` | Available on Claude Models on Google Cloud (Anthropic managed) and Claude Models on Google Cloud (Google managed) |
| `claude-opus-5` | Research preview |

A flat list hides those differences, so key your allowlist by platform as well as model. Claude Opus 5 shouldn't be treated as having the same status as Claude Opus 5.5, and Claude Opus 5.6 is tied to the two Google Cloud offerings. Some models also need the `fast-mode-2026-02-01` beta header on Messages API requests, and Microsoft Foundry uses separate IDs ending in `-fast`.